For the final number of thinking tokens in the top-level agent loop, an application on the Claude Agent SDK for TypeScript should not rely on the `estimated_tokens` values streamed in `thinking_tokens` messages, since those only approximate progress within the current block. The settled figure comes with the result message, subject to two limits: the model or provider must report a breakdown, and subagent tokens are left out. The field to read is `usage.output_tokens_details.thinking_tokens`.